Opening a Python project that imports `anthropic` in Claude Code is enough to put Claude API reference material within Claude's reach. Asking Claude for help building a feature on the Claude API has the same effect. Either condition automatically activates a skill that ships with Claude Code and needs no installation step. That skill is `claude-api`, and a developer who wants to call it up by hand can enter `/claude-api`.